**New to this. What's the quickest way to try Claude's memory tool with plain files on my laptop?**

Use `BetaLocalFilesystemMemoryTool`, a ready-made local-filesystem implementation that ships with the Python and TypeScript SDKs. In Python, give it a `base_path` and hand it to the tool runner, the SDK helper that drives the tool-use loop for you:

```python
import anthropic
from anthropic.tools import BetaLocalFilesystemMemoryTool

client = anthropic.Anthropic()
memory = BetaLocalFilesystemMemoryTool(base_path="./memory")

runner = client.beta.messages.tool_runner(
    model="claude-opus-5-6",
    max_tokens=1024,
    messages=[{"role": "user", "content": "Remember that Acme Corp prefers email follow-ups."}],
    tools=[memory],
)

final_message = runner.until_done()
print(final_message.content)
```

`until_done()` gives you the final message. The class and the runner belong to the SDK's beta namespace, but the memory tool itself needs no beta header.